**Q: Can I page through a long diff in Claude Code with pager-style keys?**

Yes, in the detail view of the earlier diff viewer, which `/diff` opens outside fullscreen rendering after you disable the `cc-plugin-diff` mod in `/plugin`.

| Action | Default keys | Movement |
| :- | :- | :- |
| `scroll:pageUp` | PageUp | Up half a viewport |
| `scroll:pageDown` | PageDown | Down half a viewport |
| `scroll:fullPageUp` | Shift+Space, B | Up a full viewport |
| `scroll:fullPageDown` | Space | Down a full viewport |
| `scroll:top` | G, Home | To the top |
| `scroll:bottom` | Shift+G, End | To the bottom |

These bindings are part of the `DiffDialog` context and apply only in the detail view. The defaults of the `Scroll` context, used for conversation scrolling in fullscreen mode, are unchanged.